**Keeping a long-running MCP tool alive in Claude Code**

A developer whose MCP tool needs many minutes to finish can stop Claude Code from ending the call early. The fix is to have the tool report how far it has gotten, in brief messages, from the start of the job to the end. A tool that installs software on 12 tablets, for example, can send one message after each tablet. These messages are progress updates, and their formal name is progress notifications. They aren't enough in the Claude app, which caps a call to a remote MCP server at four minutes total on web and desktop.